"What did the agent actually do?" is a question about a session's activity, and Claude Managed Agents (beta) gives you a place to look it up. Open the session viewer in the Claude Console. For long sessions with too many events for a person to read, you can additionally run an optional offline review job that has Claude read the events.